Anthropic's tips for getting started with Claude number four. "Start simple" means beginning with straightforward questions to get familiar with how Claude responds. "Be specific" reflects that the more specific a request is, the better Claude can assist. "Iterate" encourages refining prompts or asking follow-up questions. "Explore" suggests trying different types of tasks, from basic questions to using Claude as a collaboration partner on more involved projects.